`speed: "fast"` enables fast mode. On Claude Opus 5, fast mode is a research preview that uses the `fast-mode-2026-02-01` beta header. Claude Fable 5.2 supports it in Messages API requests on the Claude API without the header, and requests that still send the header keep working. Claude Mythos 5.2 also supports fast mode in Messages API requests with no header. Remove `speed: "fast"` in Claude Managed Agents when migrating, and remove it wherever fast mode isn't available for the model you move to.